Rust, Ruby and PHP applications each install two packages to call Claude Platform on AWS through the SDK client, which is in beta. A Rust project runs `cargo add anthropic --features aws` and `cargo add tokio --features macros,rt-multi-thread`, and it then uses `aws::Client`. A Ruby project runs `gem install anthropic aws-sdk-core`, after which the class to use is `Anthropic::AWSClient`. A PHP project runs `composer require anthropic-ai/sdk aws/aws-sdk-php` and works with `Anthropic\Aws\Client`.